A Claude Doc, which is an Artifact whose `artifact_type` is `claude_docs`, downloads from the Compliance API's Download Code Artifact Content endpoint in only one way: with `multi_file_format=zip`. The response is a ZIP archive of Word files, one for each text tab, in tab order. Files are named `NN-<tab id>.docx`, with `NN` counting from `01`, and a Doc with a single text tab yields `01-document.docx`. The archive has no `files.json` index.

```
GET /v1/compliance/apps/code/artifacts/{artifact_id}/content?multi_file_format=zip
```